To see the gap between where their energy goes and where it ought to go, a product person, designer or maker can fill in two blanks: "If AI could handle ___, I could spend more time on ___, which is where the most important decisions get made." The prompt is the last of four self-reflection questions answered before creating a builder brief, the reusable AI context document taught in Claude Academy's "AI Fluency for builders" course.